**A policy update arrives while my tool is still running**

*My Claude Messages API loop gets a `tool_use` block, the tool takes a minute, and meanwhile an operator rule changes. My code logs events in arrival order, so the `system` message lands before the result. Problem?*

Yes: that ordering produces a 400 error. A mid-conversation `system` message carrying content can't sit between a `tool_use` block and the `tool_result` that answers it. Hold the new rule until the tool finishes, then build the history in this order:

1. `assistant` turn with the `tool_use` block
2. `user` turn with the `tool_result` blocks
3. `system` message with the new rule

Position 3 is valid because it directly follows a `user` turn. It must then end the array or precede an `assistant` turn.